**Picking between IP allowlisting and short-lived credentials for our Claude Platform org. Do they solve the same problem?**

They cover different gaps. IP allowlisting, a beta feature, controls the networks a key works from but has no effect on how long the key stays valid. To limit lifetime, give your API keys a short key expiration, or switch to Workload Identity Federation, which replaces keys with short-lived tokens. In a Claude Platform organization, adding either of these is safer than allowlisting alone. You don't have to choose, since the allowlist checks Workload Identity Federation tokens on covered endpoints just as it checks API keys.